The Claude API and Claude Platform on AWS share the same support for streaming refusals, the feature in which a safety classifier ends a Claude response as it streams. Each platform covers two APIs, and all models are included in both.

| API | Status | Models |
| --- | --- | --- |
| Messages API | Available | All models |
| Managed Agents | Beta | All models |

The status depends on which API the app uses, and the choice of model doesn't change it.